Leading workers to one another, and not only supplying them with information, is the larger aim that the National Domestic Workers Alliance (NDWA) described for its work beyond negotiation. Information is something anybody can get, the reasoning goes, so what matters is where it leads a person. "What we're trying to lead people to is each other," said NDWA Co-founder and President Ai-jen Poo, closing a Q&A with Anthropic about Ask Aya, NDWA's AI support tool built on Claude.